**`evaluated_permission` of `"allow"` on a custom tool call**

The value `"allow"` on a Claude Managed Agents `agent.custom_tool_use` event means the client runs the tool and reports the output, with no confirmation event. In the Anthropic Python SDK (beta), the tool is invoked with `event.name` and `event.input`, and the `user.custom_tool_result` uses `event.id`. Here `call_tool` is a function you write.

```python
if event.evaluated_permission == "allow":
    client.beta.sessions.events.send(
        session.id,
        events=[{
            "type": "user.custom_tool_result",
            "custom_tool_use_id": event.id,
            "content": [{"type": "text", "text": call_tool(event.name, event.input)}],
        }],
    )
```